**Q: I'm new to Claude Platform. I keep seeing a dated string, `managed-agents-2026-04-01`, next to Managed Agents. What is it, and why would an API need one?**

That string is a beta header. On Claude Platform, beta headers let you access experimental features and new model capabilities before they become part of the standard API. Each one is how you opt in to something that is still in beta.

Claude Managed Agents is one of these features. Its API, which covers agents, sessions and the environments that configure their sandboxes, is in beta on the Claude API, Claude Platform on AWS, and Claude Models on Google Cloud (Anthropic managed). You enable it with `managed-agents-2026-04-01`, written exactly that way, date included.